**Finance tasks that Claude Skills cover**

An Excel model with formulas and charts, an executive presentation generated from financial data, a portfolio analysis tool with risk metrics, and an automated multi-format reporting pipeline are four different deliverables, yet one mechanism serves them all. Each can be built with Claude Skills, here meaning Claude's skills for Excel, PowerPoint and PDF documents. A developer can learn all four tasks from "Claude Skills for financial applications", a Python notebook that the Claude Cookbook published on October 15, 2025.